`/claude-api latency-optimize` reduces a Claude app's response time while quality holds. It is one of the claude-api skill's workflows and the follow-on named at the end of `/claude-api build-eval` when faster responses were the reason for building the eval. By that point the user has a runnable eval and a baseline score for the app. Spend is handled by a separate command, `/claude-api cost-optimize`.